A pharmacologist new to sequence analysis has tried every quick fix he could find, and his run still fails. He does not know whether to dig further himself, ask a community or report a bug.

The nextflow-development skill from Anthropic's bio-research plugin, published in the knowledge-work-plugins repository, ends its troubleshooting reference with a numbered order for getting help with an nf-core pipeline.

1. Check `.nextflow.log` for error details.
2. Search the nf-core Slack, linked at https://nf-co.re/join.
3. Open an issue on GitHub at https://github.com/nf-core/<pipeline>/issues, with `<pipeline>` replaced by the name of the pipeline in question.

The order moves from his own machine outward. He reads the log file for the error first, then searches the Slack workspace for that error, and opens a GitHub issue as the third step.